No approval step precedes a workflow run in Claude Managed Agents (beta). The agent writes the workflow, a program that runs many agents, and starts the run in that same turn. If you want to review a plan first, tell the agent to describe the run and wait for your approval. Should a run start that you didn't approve, ask the agent to stop it.